Project scope and global scope are the two levels at which Claude Code configuration files exist. Project-scope files live in your repository under `.claude/`, with three exceptions that sit at the repository root: `CLAUDE.md` (project instructions), `.mcp.json` (team-shared Model Context Protocol servers), and `.worktreeinclude` (gitignored files to copy into new worktrees). Global-scope files live in `~/.claude/` in your home directory and apply across all projects.